Routine bucket housekeeping can cost you data, or cut Anthropic off from the bucket, when that bucket serves Google Cloud customer-owned storage for Enterprise Frontier Safeguards (beta). A cleanup rule is one case: a lifecycle rule that deletes objects must not be added. Disabling versioning is ruled out, as is enabling Requester Pays, a default hold, object retention, a retention policy or soft delete. The labels, grants, roles and rules also stay exactly as they were set by the Terraform file, `customer-bucket-setup-gcs.tf`.